**In the Claude Console, my app's Linked customers list has rows marked `individual` with no names. What are those?**

Those are sign-in connections: lasting links between your OAuth app and individual users who signed in with Claude, a feature that is in beta. The Linked customers section on the Overview tab lists active connections of every type, and `individual` is the type a sign-in connection carries. The missing name is expected, because these rows don't name the user.

Teammates who want the same view need the Admin role. They go to the OAuth apps page in the Claude Console at platform.claude.com/customers/oauth-apps, open the app, and look at Overview. To match a row to a person, use the Connection ID shown on the app's User events tab.